Following a colleague's notes, a developer at a bike-sharing operator starts wiring a maintenance agent to outside tool servers. The notes say to paste each server's address into the agent and to expect an approval prompt before every call. The colleague used the Claude API, though, and this project runs on Amazon Bedrock.

Both pieces of advice need rechecking. The MCP connector in Claude Managed Agents, which attaches Model Context Protocol (MCP) servers to agents, is in beta on Bedrock with two differences. First, AgentCore Gateways replace MCP server URLs, so the `url` entries in the notes do not carry over as written. Second, the default permission policy differs. On the other platforms an `mcp_toolset` defaults to `always_ask`, meaning user approval before each tool call, and the developer should not assume that on Bedrock. Anthropic's Bedrock-specific guidance for Managed Agents is the thing to read before building.